**Where a per-request ID can go**

Every quiz that a pub-trivia generator produces should feel fresh, so its developer puts a newly generated UUID on the first line of the prompt, above a long set of question-writing rules. The rules are identical on each call, yet none of that text is ever reused.

Prompt caching in the Claude API keys on the exact bytes of the prompt up to each `cache_control` breakpoint, the marker that closes a cached prefix. A value that changes on every request, such as a timestamp, UUID or random ID, makes all later bytes a mismatch.

There are two remedies. The value can be eliminated from the prompt if Claude doesn't need to see it. If it has to stay, it moves to the very end, after the last breakpoint, where nothing cached comes behind it. The question-writing rules then form a stable prefix that later requests can read.